**Q: I saw the name "Clio" mentioned in connection with Anthropic. Is it an app I can use, or what is it exactly?**

Clio is a system that Anthropic uses for aggregated, privacy-preserving analysis of data. Aggregated means that the analysis looks at many interactions together and reports general patterns. Its purpose is to let Anthropic understand important trends and behaviors in how its products are used, without compromising the privacy of individuals or the confidentiality of customers. Anthropic describes Clio as one example of its approach to studying usage while protecting user data. That description applies to Clio's use for research and aggregate product analysis. Anthropic also runs a different version of Clio to improve its safety systems, and results from those runs can be linked back to individual accounts under strict access controls.